**Do workspace API keys still work, and why switch?**

Workspace API keys stayed supported after the Claude Console update of August 27, 2026, though as a legacy option. The reason to consider the newer alternatives is oversight: an organization admin can more easily follow how much each account uses and make sure keys are used legitimately. Those alternatives, each linked to one user or one service account, are personal keys and service account keys.